**Where the model name goes for the Go tool runner**

*Question:* I want `claude-opus-5-6`, 16000 max tokens and five iterations. I assumed these all sit side by side in one options struct. Do they?

*Answer:* They're split across two levels. In the Anthropic Go SDK, `anthropic.BetaToolRunnerParams` (for the beta tool runner) holds the runner's own setting, `MaxIterations`, as a top-level field. The request to Claude, meaning model, token limit and messages, is nested in `BetaMessageNewParams`:

```go
anthropic.BetaToolRunnerParams{
    BetaMessageNewParams: anthropic.BetaMessageNewParams{
        Model:     "claude-opus-5-6",
        MaxTokens: 16000,
        Messages: []anthropic.BetaMessageParam{
            anthropic.NewBetaUserMessage(anthropic.NewBetaTextBlock("What's the weather in Paris?")),
        },
    },
    MaxIterations: 5,
}
```

This whole value is the second argument to `client.Beta.Messages.NewToolRunner`, after the slice of tools.